**Q: I heard Code Mode and agent teams are mutually exclusive in Claude Code. Is that still true?**

That holds only for versions before v2.1.326. If you see the reason `it can't be used together with agent teams yet`, updating Claude Code to v2.1.326 or later lets you keep agent teams on while using Code Mode, the experimental feature in which Claude writes JavaScript that makes tool calls.

If you'd rather not update, give up agent teams by unsetting their variable:

```bash
unset CLAUDE_CODE_EXPERIMENTAL_AGENT_TEAMS
```

Start a new session after either fix. To run the teammates themselves in Code Mode, use the in-process display mode if a teammate's split pane reports `it doesn't work in background jobs`.